After a rebrand, a developer at a travel agency finds that one web address recorded in Claude Tag needs editing and a retired one should go. Both are domains of a Claude Tag bundle, and the beta `domains` resource in the Anthropic Python SDK works on them one at a time. A single domain's path is /v1/organizations/claude_tag/bundles/{bundle_id}/domains/{domain_id}, where `bundle_id` names the bundle. GET on that path is `retrieve` and POST is `update`, and each returns a `BetaClaudeTagBundleDomain`. DELETE is `delete`, whose result is a `BetaClaudeTagDeletedBundleDomain`. The `domain_id` goes first and `bundle_id` must be passed by keyword. With `client` as the SDK client and `params` as the request parameters:

```python
domains = client.beta.organization.claude_tag.bundles.domains
domains.retrieve(domain_id, bundle_id=bundle_id)
domains.update(domain_id, bundle_id=bundle_id, **params)
domains.delete(retired_domain_id, bundle_id=bundle_id)
```